A senior developer is about to hand a payments feature to a junior colleague and worries about the usual mistakes: a secret key left in browser code, card numbers passing through the app, the same order submitted twice.

According to its marketplace listing, the SumUp plugin for Claude enforces SumUp's security best practices throughout development. The listing names four. API keys are kept server-side. Handling of raw card data is prevented. Checkouts are created server-to-server. Unique transaction references are required, and their purpose is duplicate prevention. The senior developer's three worries line up with the practices on keys, card data and references. His colleague works with the plugin by asking Claude to help build the SumUp integration.